**Q: I'm pretty new to this. I figured the thinking that Claude returns is just some text I read once at the end and then throw away. Am I missing something?**

A few things, yes. Thinking blocks in a Claude API response come with two concepts to learn: summaries and signatures. They also aren't limited to arriving in a finished response, because thinking blocks can be streamed. Finally, they have a use after you receive them: a later request can send thinking blocks back to the API. So before you write code that discards them, read how returning them works. The Thinking blocks reference page on Claude Platform explains all four subjects: the summaries, the signatures, the streaming behavior, and the procedure for passing blocks back.